**New to debugging lost thinking on the Claude API. I get back labels like `system_rerendered` and `system_changed`. Which one is the actual error?**

They are two parts of one diagnosis. Preserved thinking includes a prefix check: when you replay a `thinking` block, the Claude API verifies that the conversation before it is unchanged. A break is named by a `pattern` word, which identifies the cause, and each pattern comes with a `kind`, which says what sort of change occurred. In your case `system_rerendered` is the pattern and `system_changed` is its kind. Likewise, `tool_set_changed` comes with the kind `tools_changed`. The API's diagnosis header and the `prefix_diff.py` diff script share this pattern vocabulary, so a word you see in one refers to the same cause in the other.